**Q: Hi! We standardized on Claude Fable 5.1 and our customers deploy on all sorts of clouds. Is there anywhere our turn-by-turn effort tuning won't be supported?**

One place: Microsoft Foundry (hosted on Azure). Per-message effort, the Messages API beta that sets a new level through a `system` message's `output_config.effort`, covers Claude Fable 5.1 on every other listed platform. Those are the Claude API, Google Cloud (Anthropic managed and Google managed), Microsoft Foundry (hosted on Anthropic), Amazon Bedrock, Amazon Bedrock (`bedrock-runtime`) and Claude Platform on AWS.

Send the `mid-conversation-output-config-2026-07-01` beta header, or put that value in the `anthropic_beta` body array on `bedrock-runtime`.

The per-message route is the better one for this model. On Claude Fable 5.1, changing the top-level effort between requests steers the model less reliably, and a top-level change can invalidate all or part of the prompt cache.